Amara, who writes software for a veterinary practice, is turning raw Zoom frames into pictures herself. Each frame gives her three buffers, and she isn't sure whether the same index works for all of them.

It does not. The UI Integration Guide for Zoom Video SDK Windows, in the Zoom plugin from anthropics/knowledge-work-plugins, converts YUV420 frames to RGB in its WinForms wrapper by reading the three buffers differently:

```cpp
int Y = yBuffer[y * yStride + x];
int U = uBuffer[(y/2) * uStride + (x/2)];
int V = vBuffer[(y/2) * vStride + (x/2)];
```

For the pixel at column `x` and row `y`, the Y value is read at full resolution. U and V are read at half resolution in both directions, so the row and the column are each divided by 2. Each buffer also has its own stride variable: `yStride`, `uStride` and `vStride`. These lines sit inside the pixel loop of `ConvertYUVToBitmap`.